A veterinary clinic chain charts Claude spend by clinic code, using a tag that staff set on their chats and sessions. This week's chart has an extra bar whose label begins with `anthropic:unknown`, and the developer suspects that her import corrupted a string.

Her import is fine. The Usage and Cost Analytics API, whose reports by project and project tag are in beta (header `analytics-usage-cost-2026-08-24`), returns that text itself as a `tags.claude_apps` value. It appears when a member's Claude app sends a value that matches none of the values defined for the tag. The bar therefore holds usage that arrived with a value, but one that isn't among the tag's values. To see who to ask for the right clinic code, she filters by the text in the row and groups by `actor` in place of the tag.